A configuration file that maps each platform to its Claude Opus 4.5 model ID will hold one value twice. Two platforms drop the `20251101` date and name the deprecated model with the short string `claude-opus-4-5`: Claude Platform on AWS and Microsoft Foundry. The entry for Amazon Bedrock's `bedrock-runtime` endpoint is separate from Claude Platform on AWS and holds `global.anthropic.claude-opus-4-5-20251101-v1:0`.